**Apollo's path to Claude, in sequence**

Anthropic's customer story about Apollo, a company that sells a sales engagement platform, describes its adoption of Claude in four stages.

**Stage 1: early experiments.** Apollo tried other AI models first, and by the story's account they fell short. The weak point was writing quality, for users who "don't want to spend all day thinking about outbound." Tyler Phillips, Apollo's AI Product Lead, remarked that the technology "can be very powerful, but it's not very accessible."

**Stage 2: the blind test.** Phillips, who had personally chosen Claude for his own writing, designed a systematic evaluation. Models were judged on accuracy, clarity, relevance and tone. Apollo went in with concerns about cost, since its messaging volume was high. Claude 3.5 Haiku won, with a 76% preference rate among Apollo users. "Haiku had the highest preference rate by far," Phillips said.

**Stage 3: production.** The test result was followed by a change in a business measure. In Phillips's words, "When we deployed it in production, we saw a drastic retention spike, from 20% to 23%, solely driven by the model change." Among its headline results, Anthropic's story listed a 15% increase in customer retention rates.

**Stage 4: the stated next step.** Apollo described its next frontier as building an agentic system, meaning software in which the AI takes actions as well as writing text. The system would execute actions through Apollo's APIs, answer product questions and guide users through complex workflows. Phillips framed the direction as keeping people in the work: "I believe in human plus AI versus replacing humans," with Claude acting as a teammate.